String-matching on dumped event objects is how a C# print-shop quoting tool currently fishes Claude's sentences out of a live response. The hack is brittle, and its developer wants a typed way to get only the words.

When the C# SDK tool runner (beta), the helper that runs tools for Claude automatically, is read through `runner.Streaming()`, text is reached in two steps. First, `streamEvent.TryPickContentBlockDelta(out var deltaEvent)` selects content block delta events, the ones carrying an incremental piece of content. Second, `deltaEvent.Delta.TryPickText(out var textDelta)` keeps only the text deltas. The characters are in `textDelta.Text`. Given a `runner` from `client.Beta.Messages.ToolRunner`:

```csharp
await foreach (var stream in runner.Streaming())
{
    await foreach (var streamEvent in stream)
    {
        if (
            streamEvent.TryPickContentBlockDelta(out var deltaEvent)
            && deltaEvent.Delta.TryPickText(out var textDelta)
        )
        {
            Console.Write(textDelta.Text);
        }
    }
    Console.WriteLine();
}
```

Events that fail either check print nothing.